**Worked example: reviewing a script that uses the Claude API's External Keys endpoints**

Suppose an engineer writes a test script for the beta External Keys endpoints of the Claude API, which manage an organization's external key configs. The script has three steps, shown here in pseudocode:

```
1. POST /v1/organizations/external_keys
2. POST /v1/organizations/external_keys/{external_key_id}/validate
   if HTTP status == 200: report "key works"
3. DELETE /v1/organizations/external_keys/{external_key_id}
   log response.id
```

**Step 1 uses the right endpoint.** Posting to `/v1/organizations/external_keys` is how an external key config is created, and the new config is owned by the caller's organization.

**Step 2 contains a bug.** Validation tests the config against the customer's KMS (key management service), and the endpoint answers HTTP 200 for a good outcome and a bad one alike. The code 200 signals only that the operation completed, so this script would report a working key even after a failed validation. Whether the key works is stated by the `status` field in the response body.

**Step 3 relies on a deprecated field.** In `ExternalKeyDeleteResponse`, the object returned by a delete, `id` is deprecated and `external_key_id` replaces it. The logged output does not change after switching, because the two fields always hold the same value.

The corrected steps read:

```
2. POST /v1/organizations/external_keys/{external_key_id}/validate
   if response.status == "success": report "key works"
3. DELETE /v1/organizations/external_keys/{external_key_id}
   log response.external_key_id
```